A marketing agency writes to the maker of an ad-copy tool: generation stopped mid-campaign. The tool's logs show `402 linked_organization_spend_limit_reached`, with no hint of which limit was hit.

The tool uses linked billing, a Claude Platform OAuth beta feature that charges Claude API requests to the customer's Claude organization. This response never says which limit applies, so someone at the agency with the Admin or Billing role checks three places in the Claude Console:

- **The spend cap for this app**, on the app's page under Linked platforms, where they can set or raise it. A cap set there replaces the default cap they set for all linked platforms.
- **The organization's monthly spend limit**, under Spend limits, where they can raise it.
- **The credit balance**, on the Billing page, where they can buy credits.

Resending the same request doesn't help while the cause lasts.